Teams that already do their work in Slack and want to manage tasks and follow projects there have an option among the plugins in the Claude marketplace. That option is a Slack-native app covering both project management and task handling, with everything kept inside Slack. Its name is Chaser, and its marketplace page offers an "Add to Claude" link.